**Gate 3 (step 8) of rfq-to-quote**

Gate 3 is step 8 of the `rfq-to-quote` skill in the Claude for Manufacturing plugin. It follows step 7, which drafts an internal estimating model of the customer's part. At this gate Claude is told to stop and to say that it has stopped, in words such as: "Paused at Gate 3, step 8. The model for line 1 is built and drafted below. Confirm or correct it; hours are derived from what you confirm." The estimator then either confirms the draft or corrects it.